**Which limit ended my long Claude response?**

*I request as many tokens as possible from Claude. How do I tell what stopped the output, and how much I got?*

Check `stop_reason` on the Messages API response. The value `model_context_window_exceeded` means you got the maximum possible tokens given the input size, and `max_tokens` means you got exactly the number requested. The Python example below treats any other value as natural completion. For the generated count, read `response.usage.output_tokens`.

```python
import anthropic

client = anthropic.Anthropic()

response = client.beta.messages.create(
    model="claude-opus-5-6",
    messages=[{"role": "user", "content": "Explain compilers in depth."}],
    max_tokens=20000,
)

count = response.usage.output_tokens
match response.stop_reason:
    case "model_context_window_exceeded":
        print(f"Generated {count} tokens (context limit reached)")
    case "max_tokens":
        print(f"Generated {count} tokens (max_tokens reached)")
    case _:
        print(f"Generated {count} tokens (natural completion)")
```